**No local Slack MCP server to install**

Running the Slack MCP server on one's own machine is neither necessary nor supported for this integration. Slack hosts the server itself, and the configurations for both Cursor and Claude Code point to its address, https://mcp.slack.com/mcp. This remote-only design is a stated limitation of the Slack plugin, which appears under `partner-built/slack` in Anthropic's knowledge-work-plugins repository.